A developer who wants US-only inference on Claude Models on Google Cloud (Anthropic managed) cannot get it from a workspace default. The Claude Console shows the allowed and default inference geos there as read-only: all geos are permitted, and the fallback is always `"global"`. The workspace geo for stored data is likewise not adjustable. What remains is the per-request Messages API parameter, so every call to a Claude 4.6 or later model must carry `inference_geo: "us"`.